After a memory file changes, Claude learns the outcome from the text your application sends back. `Successfully deleted /memories/old_file.txt` confirms a `delete`, and `Successfully renamed /memories/a.txt to /memories/b.txt` confirms a `rename`. A new file from `create` is acknowledged with `File created successfully at: /memories/a.txt`. Two confirmations look alike: `The file /memories/todo.txt has been edited.` names the path and answers `insert`, while `The memory file has been edited.` names no path, comes with a line-numbered excerpt, and answers `str_replace`. These are the recommended, adjustable success strings of the Claude API memory tool.